When filling in the `name` of a Model Context Protocol (MCP) server for the Claude Messages API's beta MCP connector, keep it brief and draw on four kinds of characters: ASCII letters, digits, hyphens and underscores. `example-mcp` fits, while `localhost:8080` does not because of its colon. The same name goes in the toolset:

```json
{ "type": "mcp_toolset", "mcp_server_name": "example-mcp" }
```

On Claude Opus 5.6 and Claude Sonnet 5.6, where the API checks server names, following this convention prevents the 400 error with code `mcp_server_name_invalid`.